Because the MCP tunnel proxy in Claude Enterprise passes an MCP server's response through without altering it, a 421 or a redirect status originates at the server. Correct the server's settings for a 421, and correct the connector URL for a 301, 302, 307, or 308. You can recognize this situation in the proxy log as `request completed` followed by one of those statuses.